# Store memory in the commerce-agents reference merchant agent

Anthropic's GitHub repository anthropics/commerce-agents contains a reference merchant agent, an agent that works with the operator of a business inside their back office. Its memory is defined by whom it belongs to, what may enter it, and which rules govern it afterwards. In the paths below, `merchant_agent/` stands for `merchant-agent/core/merchant_agent/`.

**Whom it belongs to.** The agent keys memory by `merchant_id`. The key comes from `memory_subject` in `merchant_agent/executor.py`. In a marketplace deployment, where many sellers share one platform, the memory subject is the operator's own business, identified by its `merchant_id`. A shopper's facts are keyed by the shopper instead.

**What may enter it.** The extraction prompt in `merchant_agent/memory.py` decides what counts as worth remembering. It admits what the operator stated about running the operation. It excludes anything drawn from listings, reviews, buyer messages or metrics, and it excludes anything about an identifiable customer. A statement by the operator about how they run their store is therefore the kind of material the prompt accepts, while a figure from a metrics result or a sentence from a product review is not.

**Which rules govern it.** The merchant agent does not define its own handling for the rest of the memory lifecycle. The write filter, retention, delete, purge and the `enable_memory` setting all follow the shared rules. The commerce-merchant-operations skill, part of the commerce-builder plugin for Claude Code, refers readers to the commerce-trust-safety skill for those rules.